**One setup job so a game studio can log in**

At a game studio, six designers want to open the dialogue-writing agents in a browser using their company accounts. The studio runs self-hosted Claude Managed Agents, and the build engineer asks how much work each new person will need.

Sign-in for the console, the webpage the server serves at its API address, is set up once by an administrator. There are three steps:

1. Set up single sign-on, including the terminal login that lets developers log in from a terminal.
2. Serve the console over HTTPS.
3. Add the console's address to the terminal-login application in the identity provider.

Opening the console and signing in confirms the setup.

If the engineer only wants a look at the console on one machine first, the release includes a mock sign-in provider that he can use instead.